Federal income tax in this estimate is not figured on the full annualized net profit. The deductible half of self-employment tax comes off first, leaving a figure called adjusted net income, and only then is an assumed federal bracket applied. For a fictional freelancer with USD 142,000 in annualized profit, removing USD 10,032 leaves USD 131,968 to be taxed at the assumed rate. The approach is shown in the worked quarterly estimate example of tax-season-organizer, a skill in Anthropic's Small Business plugin.